Cursor pagination applies to two endpoints of the Claude Enterprise Spend Limits API: `GET /v1/organizations/spend_limits/effective` and `GET /v1/organizations/spend_limit_increase_requests`. Each request returns up to `limit` rows along with a `next_page` value. That value is opaque, so it should be sent back exactly as received in the `page` parameter of the following request. The sequence is complete once `next_page` is `null`.